**Who actually operates Claude Models on Google Cloud (Anthropic managed), and who sends the bill? I assumed Google did both.**

The work is split between the two companies. Anthropic runs the service: Claude Models on Google Cloud (Anthropic managed) is the Claude API itself, operated by Anthropic. Google Cloud handles access and billing, and you reach the API through your own Google Cloud project.

So Google Cloud decides who gets in and charges for the usage, but it isn't the party running the API. Keep the "(Anthropic managed)" part of the name in mind when you talk to colleagues or read instructions, because this is one of two Google Cloud offerings for Claude. Confirm which of the two you use before you follow any setup steps.